**Zoom WebSockets prerequisites**

Zoom WebSockets have three prerequisites, as listed by the `setup-zoom-websockets` skill in the Zoom plugin for Claude. You need a Server-to-Server OAuth app in the Zoom Marketplace; that app's Account ID, Client ID and Client Secret; and a WebSocket subscription with events enabled. For complete authentication flows, the skill refers readers to the zoom-oauth skill. It also recommends using its 5-Minute Runbook, `RUNBOOK.md`, before deep debugging.